**Status checks ten times a second**

Sana operates a Model Context Protocol (MCP) server for architectural simulations. Its logs are flooded by one client that asks about a twenty-minute job every 100 milliseconds.

In the MCP Tasks extension, defined by SEP-2663 (created 2026-04-27), the `Task` object that clients poll has an optional `pollIntervalMs` field. It is the server's suggested polling interval in integer milliseconds, and clients SHOULD honor it to avoid overwhelming the server. Sana can set `"pollIntervalMs": 30000` to suggest one check every thirty seconds.

The value MAY change during the task's lifetime. She could lower it as a simulation nears its end, and the client's author should wait according to the most recent value instead of the first one received. SEP-2663 is a historical record of the accepted design, with the current MCP specification authoritative.